**Q: Response shape for listing compliance activities? Is it a bare array?**

It is an object. `GET /v1/compliance/activities` in the Compliance API returns the activity objects inside a `data` array, alongside three other top-level fields: `first_id` (string or null), `last_id` (string or null), and `has_more` (a boolean that defaults to `false`). All of these top-level fields are optional.

```json
{
  "data": [],
  "first_id": null,
  "has_more": false,
  "last_id": null
}
```

The list is paginated, and `has_more` is the field that tells you when to stop. A page can hold fewer than `limit` activities while `has_more` is `true`, so a short page does not mean you reached the end. Keep paging until `has_more` is `false`.